**What am I supposed to send back when a Claude Managed Agents session pauses on a tool call, and what if I'm disconnected at that moment?**

The reply depends on the call. When its `evaluated_permission` is `ask`, answer with `user.tool_confirmation`. When it's a call to a custom tool, answer with `user.custom_tool_result`.

A disconnect at that moment is dangerous because the event stream has no replay. If it drops while an `agent.tool_use`, `agent.mcp_tool_use` or `agent.custom_tool_use` awaits resolution, the session idles, your client reconnects without seeing the call, and no resolution ever arrives. To avoid the deadlock, open `GET /v1/sessions/{id}/events/stream` on each reconnect, also fetch `GET /v1/sessions/{id}/events`, dedupe by event ID, and resolve whatever is still pending.